**Asking for deeper reasoning from a Claude Code skill**

A skill that handles a hard task, such as fixing a GitHub issue, can ask for deeper reasoning each time it runs in Claude Code. The request is a single word written into the skill's content, and its position there is up to the author:

```yaml
---
name: fix-issue
description: Fix a GitHub issue
disable-model-invocation: true
---

ultrathink

Fix GitHub issue $ARGUMENTS following our coding standards.
```

The word that makes the request is `ultrathink`.